# Four misreadings of Access Transparency log verification

Anthropic's transparency log for Access Transparency events is in beta and is read through the Compliance API. Each claim below sounds plausible and is wrong.

**"The response came from Anthropic's API, so it can be believed."** Verification happens on the customer's own infrastructure, and API output counts as untrusted until it checks out against two values held locally. One is the origin string, `axt.anthropic.com/<organization UUID>`, derived from the organization's UUID. The other is the checkpoint (the signed commitment to the log's entries) saved by the previous run.

**"Any key in the verifier key set is usable."** A verifier calculates each fingerprint on its own, by base64-decoding `public_key` and taking the SHA-256. Keys survive only when the algorithm is supported and the fingerprint is listed in Anthropic's Published key fingerprints table. The key's dates are taken from that table as well.

**"An inclusion proof always refers to the checkpoint already verified."** An inclusion proof shows that one event is in the tree, and its response can contain another checkpoint. Nothing may be verified against that checkpoint until its origin line and signatures pass and a consistency proof ties it to the verifier's history.

**"Exit status `1` from `axt-verify` always means an event was altered."** `axt-verify`, Anthropic's open-source verifier, also returns `1` when the log has started writing a leaf version (a numbered field set for log entries) that the installed release cannot rebuild. Every event with such a leaf is reported as failed, even one with none of the version's optional fields, while leaves of supported versions verify normally. Running a release that rebuilds the version, on the same `--state` file, clears these failures, and the append-only check picks up from the last run's end.